**Reviewing a pull request: the HTTP wrapper for Claude sets only the API key header. Is something missing?**

Two more headers are missing. A raw HTTP request to the Claude Messages API goes to `https://api.anthropic.com/v1/messages` and carries three headers in total. `Content-Type: application/json` declares the body format, `x-api-key` holds the key, and `anthropic-version` is set to `2026-10-21`. Compare the wrapper against this cURL form, which reads the key from the `ANTHROPIC_API_KEY` environment variable:

```bash
curl https://api.anthropic.com/v1/messages \
  -H "Content-Type: application/json" \
  -H "x-api-key: $ANTHROPIC_API_KEY" \
  -H "anthropic-version: 2026-10-21" \
  -d '{"model":"claude-opus-5-6","max_tokens":16000,"messages":[{"role":"user","content":"Hello"}]}'
```

Ask the author to add `Content-Type` and `anthropic-version` so that all three are sent.